The maintainer of an in-house Python wrapper, used by a birdwatching app and several others, maps each rejected feature to a fix-up function. She must decide what happens when the API reports a feature name that her table lacks.

Her wrapper supports message threads, the Claude Messages API beta (header `message-threads-2026-08-12`) that holds a conversation on the server. A 400 `thread_unsupported_request` names the offending feature in `error.details.unsupported` when that field is present. Any value the code doesn't recognize means "send without `thread`".

```python
details = body["error"].get("details", {})
if details.get("error_code") == "thread_unsupported_request":
    if details.get("unsupported") not in known_fixes:
        request.pop("thread")
```

Here `body` is the parsed error and `known_fixes` is her own table. Without `thread`, the retry is an ordinary request, so it needs the full `messages`, `system` and `tools` from the app's own copy.